**Fields of a `guardrail.trace` event**

The Claude apps gateway's `guardrail.trace` audit event, enabled by `guardrail_trace: true` on an Amazon Bedrock upstream (Claude Code v2.1.314 or later), holds `request_id`, the developer's `sub` and `email`, the `upstream` the reply came from, the guardrail's `action` (such as `INTERVENED`), and `filters`. That list is empty when AWS sends no filter detail. Each `filters[]` entry has `side` (`input` or `output`), `guardrail` (the guardrail's ID), and `policy` (the Bedrock policy and list, such as `contentPolicy.filters` or `sensitiveInformationPolicy.piiEntities`). Entries can also carry fields such as `action`, `name`, `type`, `confidence`, `filterStrength`, `score`, and `threshold`.